At Nadia's company, the platform team runs Claude Code through Amazon Bedrock. A vendor told them its CLI would suggest a plugin the first time Claude used it, but nobody on the team has ever seen that suggestion.

The suggestion comes from a `<claude-code-hint />` tag that the CLI writes to stderr, and Claude Code shows the resulting install prompt only when its analytics are on. A session with analytics off never prompts. On a third-party provider such as Amazon Bedrock, the automatic telemetry opt-out applies, which accounts for Nadia's team.

Other setups have the same outcome. A session with `DISABLE_TELEMETRY`, `DO_NOT_TRACK` or `CLAUDE_CODE_DISABLE_NONESSENTIAL_TRAFFIC` set also shows no plugin hint prompt, even when the CLI writes the tag correctly.